`profile.programs`, on a user profile retrieved with the Anthropic Python SDK, holds the program statuses of an end customer, meaning a customer of a platform built on the Claude API. Among them is the data retention exemption, which shows whether Anthropic approved that end customer for zero data retention (ZDR). The profile comes from a retrieve call on an `anthropic.Anthropic()` client, given the profile's ID:

```python
client = anthropic.Anthropic()

profile = client.user_profiles.retrieve(profile_id)

print(profile.programs)
```

No beta starting with `user-profiles-` should be sent, since some leave the status out.